A founder selling scheduling software has a list that mixes clinic managers, gym owners and salon directors. One template reads wrong for most of them, and she has no time to write each email by hand.

The Enginy plugin for Claude includes a skill for this called `ai-message-builder`. According to Enginy's marketplace listing, it writes a personalized email for each prospect using that prospect's company and role. It relies on AI Messages, which generate full emails at send time.

Because the emails are produced when they are sent, the preview step matters to her. The skill previews an example with missing data, so she can read how a message turns out when a record is incomplete. It also includes an unsubscribe option, which matches the listing's instruction to put one in every cold email and honor opt-outs.